Claude Platform on AWS is a Claude Code deployment option that is best for organizations wanting AWS Marketplace billing together with Claude API features. It is billed pay-as-you-go (PAYG) through AWS Marketplace and is available in multiple AWS regions. Authentication uses an API key or AWS credentials. AWS Cost Explorer tracks cost, and the enterprise features are IAM policies and CloudTrail.